**How do I pull a list of compliance activity from Anthropic's Compliance API? I can't find the right route.**

The endpoint you want is called "Query compliance activities", and you reach it with a GET request to this path:

```
GET /v1/compliance/activities
```

It lists compliance activities for the authenticated tenant. The tenant that the request authenticates as is therefore the one whose activities come back. In the Compliance API reference on platform.claude.com, the endpoint appears on the Activities page. That page also defines the type `ActivityListResponse`, a union of activity types that includes `AbuseDecisionReceived` and `AccountDeleted`.